Claude Fable 5.1 and Claude Fable 5.2 respond differently to the same instruction about thinking. Given a prompt line such as "answer directly without deliberating," Claude Fable 5.1 usually complies. Claude Fable 5.2, in Anthropic's testing, went on thinking despite such a line when effort, the parameter for thinking depth, was `medium` or higher. The difference appears with no code change, so look for lines of this kind when moving prompts from the older model to the newer one.